A Python developer building an inventory forecasting agent hunts through the Anthropic SDK for a method that renews a wholesaler's expiring Claude token, and finds none.

No SDK covers `auth.claude.com`, so in Linked billing (Claude Platform OAuth beta) the refresh is a plain HTTP call: a JSON POST with a `refresh_token` grant. It carries the customer's refresh token, the app's `client_id`, and a client assertion, which is a JWT from the developer's identity provider for the app's **Expected audience**. The `httpx2` library comes with the Anthropic Python SDK. Here `refresh_token` holds the wholesaler's stored token, and failure handling is omitted:

```python
import os
from pathlib import Path

import httpx2

assertion_file = Path(os.environ["CLIENT_ASSERTION_FILE"])

response = httpx2.post(
    "https://auth.claude.com/v1/oauth/token",
    json={
        "grant_type": "refresh_token",
        "refresh_token": refresh_token,
        "client_id": "clid_01ABcDeFgHiJkLmNoPqRsTuV",
        "client_assertion_type": "urn:ietf:params:oauth:client-assertion-type:jwt-bearer",
        "client_assertion": assertion_file.read_text().strip(),
    },
    timeout=10,
)
```

The `client_id` shown is an example; the developer supplies the app's own.